**Q:** Our Claude Managed Agents sessions sometimes run overnight with nobody watching. How should the Python stream loop deal with tool calls that want permission, without confirming the same one twice?

**A:** With the Python SDK (Managed Agents is in beta), run this for each tool-use event. `confirmed` is a set of the IDs you have already confirmed in this session:

```python
if event.evaluated_permission == "ask" and event.id not in confirmed:
    confirmation = {
        "type": "user.tool_confirmation",
        "tool_use_id": event.id,
        "result": "allow" if approve(event) else "deny",
    }
    client.beta.sessions.events.send(session.id, events=[confirmation])
    confirmed.add(event.id)
```

You write `approve()` yourself: it asks a person or applies your own rule. When the session is unattended, as on your overnight runs, it should deny. The set check skips any call you have already answered.